An issuer URL with a path component, such as `https://auth.example.com/tenant1`, gives a Model Context Protocol (MCP) client three endpoints to try when discovering authorization server metadata. The 2026-07-28 MCP specification says clients MUST follow this priority order: OAuth 2.0 Authorization Server Metadata with path insertion, then OpenID Connect Discovery 1.0 with path insertion, then OpenID Connect Discovery 1.0 with path appending.

```
https://auth.example.com/.well-known/oauth-authorization-server/tenant1
https://auth.example.com/.well-known/openid-configuration/tenant1
https://auth.example.com/tenant1/.well-known/openid-configuration
```